When a Claude Enterprise member asks for a higher spend limit, the increase request contains no figure. The admin chooses the new limit and sends it as `amount` at approval time. That call writes a per-user limit for the requester and moves the pending request to `approved`. In the Spend Limits API (Claude Enterprise organizations only), the endpoint is `POST /v1/organizations/spend_limit_increase_requests/{id}/approve`, and the Enterprise Admin API key used for it needs `write:spend_limits`.